**Reading `request completed` lines from `mcp-proxy`**

`request completed` is the message to look for in the log of `mcp-proxy`, the proxy of the tunnel stack, after a test tool call through a Claude Enterprise MCP tunnel on Kubernetes. Run this command within 2 minutes of the call:

```bash
kubectl -n mcp-tunnel logs -l app.kubernetes.io/component=gateway \
  -c mcp-proxy --prefix --tail=-1 --since=2m | grep "request completed"
```

The relevant line has the connector's hostname in its `request_host` field. Its `status` field holds the response from your MCP server.